Searching for trials in Anthropic's clinical-trial-protocol-skill (anthropics/healthcare repository) depends on a server that must be installed first. Users either configure it by hand in the Claude Desktop settings or drop its `.mcpb` file into Claude Desktop. Verification is automatic, since Step 1, the research step, checks the MCP connection when it starts. This required component is the clinical trials MCP server.